**Why does my Claude agent hang on a tool call, and how do I unblock it from Rust?**

*So the agent announces a tool call and then just sits there. Am I supposed to do something?*

Check the call's `evaluated_permission`. In Claude Managed Agents (beta), an `AgentToolUse` or `AgentMcpToolUse` event with the value `Ask` is paused until you approve or refuse it. Reply with a `user_tool_confirmation` event carrying the call's ID and a decision of `Allow` or `Deny`:

```rust
use anthropic::types::beta::sessions::events::{
    BetaManagedAgentsAgentEvaluatedPermission as Permission,
    BetaManagedAgentsEventParams as UserEvent,
    BetaManagedAgentsStreamSessionEvents as Event,
    BetaManagedAgentsUserToolConfirmationResult as Decision, EventSendParams,
};

match event {
    Event::AgentToolUse(call) if call.evaluated_permission == Some(Permission::Ask) => {
        let decision = if approve(&call.name, &call.input) { Decision::Allow } else { Decision::Deny };
        let reply = UserEvent::user_tool_confirmation(&call.id, decision);
        events.send(EventSendParams::builder().session_id(&session.id).events([reply]).build()).await?;
    }
    _ => {}
}
```

`events` is `client.beta().sessions().events()`. You write `approve` yourself: it asks a person or applies your rule. Deny when nobody is watching the run.